A `400` response without any error code, received while adding or updating a Claude Tag Bundle credential, is what a value outside a field limit produces. Typical causes include a `display_name` that is too long or too many `allowed_hosts` entries. Error handling for the beta Claude Tag API, which serves Claude Enterprise organizations only, can tell this apart from a full Bundle of 100 credentials, because that case names `credential_limit_exceeded`.